Green checkmarks appear in a research team's dashboard each time their dataset-cleaning agent stops working, because the dashboard treats "session idle" as "job done". Last week a checkmark appeared on a job whose protein dataset was only partly cleaned.

An idle session in Claude Managed Agents doesn't always mean success. A refusal, which happens when a safety classifier declines a request, ends the agent's turn, and the session goes idle at that point too. The idle event holds the evidence in two places, `stop_reason` and `stop_details`. The turn counts as refused when either of them has the type `refusal`.

The dashboard should therefore inspect both fields on every idle event before it picks a status. Testing only one field risks missing a refused turn. When either matches, the job gets marked as declined instead of complete.